A fourth-year PhD candidate has used the same mouse tissue for years and realizes she can't say why she treats it as non-negotiable. The Parameter Inventory, Phase 1 of the Parameter Fixation Strategy in the scientific-problem-selection skill of Anthropic's Bio-Research plugin, puts that question to her directly. After marking which project parameters (defining choices such as system or method) are fixed, the scientist is asked why each one is fixed and chooses among five reasons: A, her own expertise or passion; B, lab resources or capabilities; C, advisor requirements; D, thinking it is the "best" solution; or E, historical accident, meaning she simply started that way. She goes through the options once for the tissue and again for every other parameter that she marked as fixed.